Getting a machine failure diagnosed is one job, and getting the result into tomorrow's production report is another. Anthropic's Claude for Manufacturing plugin joins the two by passing the output of its `breakdown-diagnosis` skill to its `daily-production-report` skill, so the cause and the lost time show up in the morning report's downtime log and exceptions. That pairing is the plugin's Chain 4, published in the anthropics/claude-plugins-official repository on GitHub under the skill name `breakdown-to-next-report`.